# Comparison: dedicated tools and the shell in Claude Code

Claude Code can often do a job either with a dedicated tool or with a bash command. Two releases steered it toward the dedicated tools.

| Release | Tools favored | Bash equivalents named |
|---|---|---|
| 2.1.21 (January 28, 2026) | Read, Edit, Write | cat, sed, awk |
| 2.1.31 (February 4, 2026) | Read, Edit, Glob, Grep | `cat`, `sed`, `grep`, `find` |

The earlier release improved Claude Code's preference for file operation tools. The later one worked through the system prompts, which were rewritten to guide the model more clearly, and it named the search tools Glob and Grep as well. The reported effect of the 2.1.31 change was less unnecessary bash usage.

Shell commands remained part of the product, and other changes from the same period addressed how they ran and how they were permitted.

**Python commands in VS Code.** Version 2.1.21 started activating the Python virtual environment automatically in VS Code, which ensured that `python` and `pip` ran against the correct interpreter. Users could configure this through `claudeCode.usePythonEnvironment`.

**Permission rule syntax.** With 2.1.20 (January 27, 2026), a rule written as `Bash(*)` was accepted and meant the same as the plain rule `Bash`. Either spelling produced an equivalent rule.

**Background agents.** The 2.1.20 release also changed when these agents asked for approval. They began prompting for tool permissions before they launched.